**Collecting a turn's tool outputs into one user message**

After a subagent requests tools in Anthropic's Python orchestration mode example for the Claude API, its loop gathers one result per call and sends them together as a single user message, unless the subagent filed its report. Each entry looks like this:

```python
{
    "type": "tool_result",
    "tool_use_id": block.id,
    "content": output,
    "is_error": is_error,
}
```

The `output` depends on which tool was called: "Findings recorded." for `report_findings`, whatever `handle_bash_block` returns for `bash`, and the error text "unknown tool: <name>" for anything else. The choice is made by matching on `block.name` of each `tool_use` block.